**Who can clear a policy parse error**

Sofia, a QA tester, sees Claude Code exit with `Managed settings document could not be parsed as a JSON object`. She spends twenty minutes cleaning up her personal settings file with no effect.

Nothing in a user's own settings files causes or clears this error. It concerns managed settings, which the organization deploys to the machine, so Sofia needs to ask her administrator to fix the deployed document.

The administrator reads the source named at the start of the line and has two options: fix that document so it parses as a JSON object, or remove the file, profile, or registry value. An empty file is not a cause. Claude Code treats an empty `managed-settings.json` as `{}`, and it doesn't block launch.